**Compaction and context editing: beta features on Claude Opus 5.6**

Compaction and context editing are both in beta, and each behaves differently on Claude Opus 5.6. For compaction, the model writes longer summaries than Claude Opus 5.5, so a low `max_tokens` (`maxTokens` in Java and PHP, `MaxTokens` in C# and Go) can leave a summary cut off or missing. Context editing can clear old tool results, and Claude Opus 5.6 doesn't get the advance warning that Claude Opus 5.5 receives. Leave room for the summary, and check that the agent saves needed results in time.